# Briefing: three limits of the Salesforce path in `crm-autopilot`

The `crm-autopilot` skill in Anthropic's small-business plugin reaches Salesforce through the Headless 360 server, which the business owner adds as a custom connector. The server exposes four tools: `discover` finds operations, `describe` shows the parameters of one, `dispatch_readonly` performs reads, and `dispatch` performs the one write the owner approved. The skill's Salesforce reference file, `salesforce-fields.md`, names three things this path cannot do.

**Deleting records.** The connector has no delete operation. The reference file's full entry reads: "No operation exists; the skill never wanted one."

**Arbitrary joins in a single read.** SOQL, the query language used for reads, covers two shapes. One is the parent lookup, such as contact → account or opportunity → account. The other is a single level of child subquery, such as the contact roles under an opportunity. A question wider than these takes two reads, and the skill's report states that.

**Going beyond the owner's permissions.** The `dispatch` tool runs as the signed-in owner and carries that person's access. When the owner cannot edit a field in Salesforce, the skill cannot edit it either. Claude is told to report the resulting error as a limit on the owner's access, not as a failure of the plugin.

Each limit shows up differently for the owner. A deletion cannot be carried out at all. A wide query still gets answered, in two reads that the report discloses. An edit to a restricted field comes back as an error attributed to the owner's Salesforce access.